The developer behind a concert ticketing site's help desk gave Claude four labels to sort fan messages: "Tickets", "Orders", "Problems" and "General". A fan whose purchase never arrived fits three of them, and such messages end up in different queues.

Fix the labels first. In ticket routing with the Claude API, Claude's ability to route effectively is directly proportional to how well-defined the system's categories are. Write a clear list of user intent categories, meaning what the customer wants, such as "Order-related" with subcategories like order status inquiries and order modifications.

Intent is one signal among several. Urgency, customer type, SLAs (service level agreements) or language might also influence routing and prioritization. A missing ticket for tonight's show and one for next spring share an intent but differ in urgency, so consider these other criteria while building the system.